Depreciation on a worn part lowers what is paid for the part and leaves its labor alone in the desk_agent eval's invented Acme Insurance manual. To compute it, take whole years between the date of loss and the part's last replacement (or the vehicle's first in-service date when no replacement is recorded), subtract any "after year" years, and multiply by the yearly rate. The result is held between 0% and the stated maximum. This calculation is the wear items rule of step 9.4, adjusted repair cost, in Anthropic's claude-cookbooks repository.